**Q: Why does the Claude Security GitHub workflow have a second job, and when do the fixes show up?**

The second job, `claude-security-fixes`, drafts suggested fixes when the scan step sets `suggest_patches: later`; the value `"false"` leaves fixes out. It reruns the first job's steps (anchored there as `&steps`) with that job's `report` output:

```yaml
claude-security-fixes:
  needs: claude-security
  if: ${{ !cancelled() && needs.claude-security.outputs.report != '' }}
  runs-on: ubuntu-24.04
  timeout-minutes: 240
  steps: *steps
```

On a small pull request, this second review arrives about 9 to 13 minutes after the first, with a receipt of its own. AI agents write each suggested fix, so review it before you commit it.